**Q: How should I sort a dozen template variables so that my Claude API prompt caches well? Is there some scheme people use?**

Classify each one by how often it changes. There are four stability classes:

1. Never changes
2. Changes per session
3. Changes per turn
4. Changes per request (timestamps, UUIDs, random IDs)

Next, check that the rendered prompt runs in that same order, with stable content physically ahead of volatile content. Check the rendered result (`tools`, then `system`, then `messages`), since that is what the cache matches on. The reason is prefix matching: a changed byte invalidates every `cache_control` breakpoint at or after it, so a volatile value placed early spoils the stable content behind it. For the fourth class, removal is an option; otherwise those values go at the very end.